Claude may still have useful work to do while a slow test run is in progress on the Claude Messages API. In that case its response contains calls to the application's other tools and no call to `wait`, the tool for pausing until a result arrives. Those calls get ordinary answers, and the test outcome goes into whichever message the application sends next after the tests complete. This is one of the ways Claude can respond to an async tool's `status: "running"` result.